**Q: I was browsing the anthropics/financial-services repo on GitHub and saw a command called `/analyze-swap-curve`. What is it for?**

It is one of the eight commands in the partner-built LSEG Financial Analytics Plugin, which packages LSEG's financial analytics MCP tools into higher-level workflows. This command builds the interest rate swap curve for a currency and analyzes it. It then overlays two other sets of data, government yields and inflation breakevens, and uses the combined picture to identify curve trade opportunities. The command's own description reads: "Analyze the swap curve with government and inflation overlays to identify curve trade opportunities". Its file is `plugins/partner-built/lseg/commands/analyze-swap-curve.md`.